**Q: New to Claude Code here. Which `/loop` option makes something run only once, like a nudge this afternoon?**

Skip `/loop` for that and describe the reminder in natural language. Either a clock time or a delay works:

```text
remind me at 3pm to push the release branch
```

```text
in 45 minutes, check whether the integration tests passed
```

Claude schedules a single-fire task, which deletes itself after running, so there is nothing to clean up. It uses a cron expression to pin the fire time to a specific minute and hour, then confirms when the task will fire. The reminder is a session-scoped task, meaning it belongs to the Claude Code session where you asked for it.